**Letting workspace members export their claude.ai history**

To let members of a claude.ai Team or Enterprise workspace export their conversations, for example to import them into Claude Desktop on third-party (3P), a workspace owner opens **Organization settings > Data and privacy** on claude.ai. The control to turn on there is **Allow members to export their own data**, and it is visible to owners only. If it is missing even for an owner, self-service isn't possible and the next step is Anthropic support. HIPAA-ready organizations are an exception, since the export can't be enabled for them.